**`authorization_servers` with split metadata**

`authorization_servers` is a field in an MCP server's `/.well-known/oauth-protected-resource` document. Check it on a Claude Enterprise MCP tunnel when the OAuth authorization server is inside your network or blocks Anthropic with a source-IP allowlist, and has both a tunnel route and split metadata. The field must list the hostname of that route, or sign-in can fail. If the hostname is there, continue with the standard connector steps. If it's missing, edit the document.